**`execution_identity` on an Amazon Bedrock session**

`execution_identity` holds the IAM role that a Managed Agents session (beta) on Amazon Bedrock runs as. It is an object with two members, a `type` of `aws_role` and the role's ARN:

```json
{"type": "aws_role", "role_arn": "<role ARN>"}
```

The role is set when the session is created and does not change. It is separate from the execution role of the sandbox, the environment whose ARN is given in `environment_id`.